**Granting a worker permission depends on where Claude is served**

Before a tool-executing worker can serve a `self_hosted` environment in Claude Managed Agents (beta), an administrator has to authorize it, and the step varies by cloud. With Claude Models on Google Cloud (Anthropic managed), the grant is made on the project and therefore covers every workspace inside it; the role to grant is `roles/claude.user`. With Claude Platform on AWS, authorization takes the form of a managed policy attached to the principal that the worker runs as, and that policy is named `AnthropicSelfHostedEnvironmentAccess`.